Nadia, an organization owner, decides that inactive members stay signed in too long and cuts the limit from 30 minutes to 15. Testing right away in a session she opened earlier, she is still signed in after 20 quiet minutes and suspects the save failed.

The setting is **Session idle timeout** on the Claude for Government Config page, and a shorter value reaches people in two ways. New sign-ins get it immediately. Members who are already signed in move to it within the timeout period their session already had, which for Nadia's older session is 30 minutes.

A fresh sign-in is the quick way to test. The setting is also a restriction: if her tenant sets 30 minutes, her organization can tighten it to 15, but a value of 60 would have no effect.